Prototypes at a family-history startup are built against the first-party Claude API, while production must go through AWS. The developer's worry is a gap between the two: a capability that works in the prototype might not exist yet where the app ships.

Who operates the service decides how large that gap is. Anthropic operates Claude Platform on AWS, so its API surface matches the first-party API with same-day parity. Amazon Bedrock is partner-operated: AWS runs the service, release schedules vary, and it offers a subset of features. For a team that wants production to track the first-party API, Claude Platform on AWS is the fit.

Parity has some per-feature exceptions, so the developer should confirm that each feature the family-tree assistant depends on is available on Claude Platform on AWS before shipping it.